Samir maintains a deployment plugin for his team's SSH remote sessions. A slash command in it used to approve routine tool calls from its header, the `hooks` key of its frontmatter, and the team wants that approval back.

With Claude Desktop 19.9903.1 or later, in **Auto mode**, header hooks in skills, slash commands, and sub-agents don't approve tool calls. Samir has two places to move the hook:

* The plugin's `hooks` directory, within the limits on plugin hooks. A plugin's hooks aren't guaranteed to run on a host.
* A settings file on the host.

If he chooses managed settings, he follows "Add a key to Claude Code managed settings," because new managed settings can replace Claude Desktop's policy, including the sandbox. He checks what the hook approves beforehand, moves only the approving part, and removes that part from the header afterward.